Volume removal on Docker Compose follows the state of the session in self-hosted Claude Managed Agents. The stack deletes the session's `/workspace` volume along with every file inside it:

- **Archived:** within about 1 hour.
- **Deleted:** within about 2 hours.
- **Idle, with no tool call waiting:** 7 days after the last turn.
- **Ended by a failure:** 7 days after the last turn, even when the session is archived.

One state is exempt. While a session waits for your client or a worker to answer a tool call, the volume stays, however long the wait lasts.